A backend developer starts a long refactoring job in a Code session in Claude Desktop, closes his laptop to catch a train, and expects to find the work stalled when he opens the lid again. His habit has been to type a nudge into the session after every nap the machine takes.

Claude Desktop v1.25927.0 (2026-08-04) added automatic resume for Code sessions interrupted when the computer goes to sleep. The session picks up without his prompting in the ordinary case. The exception is when resuming isn't safe: only then does a banner appear with a manual Continue button, which he clicks to carry on. The release also let him continue the interrupted session in the cloud instead.